**Q: Do I have to go through all five phases of the UI5 Modernization plugin even when there's just one kind of problem I want fixed? I assumed it was all or nothing.**

It isn't all or nothing. For targeted fixes, the UI5 Modernization plugin for SAPUI5 and OpenUI5 applications lets you invoke individual skills, such as:

```
/fix-deprecated-controls
/fix-js-globals
/fix-csp-compliance
/modernize-test-starter
```

For example, `/fix-deprecated-controls` handles deprecated control replacement, `/fix-js-globals` is one of the skills for global namespace elimination, and `/fix-csp-compliance` handles CSP (Content Security Policy) compliance. The full five-phase workflow is a separate entry point, `/modernize-ui5-app`, for when you want the end-to-end modernization.